**Q: I'm new to sales development and keep hearing about an "overnight account sweep" at Anthropic. What does it actually do?**

The overnight account sweep is a workflow that Anthropic's business development team runs in Claude Cowork. It works overnight across every account and checks for warm signals, with hiring intent and funding news being two examples. The purpose is prioritization: business development representatives, usually shortened to BDRs, start the day already knowing where to focus. John Albert and Taylre Duarte of Anthropic show the sweep in the on-demand webinar "Claude for Business Development Representatives", where it is one of two workflows built live.